A developer saved the identifier of a Slack channel where Claude was set up. A teammate later removed the channel's setup and created it again, and now the saved identifier returns 404.

This is expected for Claude Tag. In the Anthropic Terraform provider's `anthropic_beta_claude_tag_slack_channels` data source, a channel's `id` starts with `slch_` and does not change for as long as the channel is set up, with one exception: a channel that is not configured can get a new one. A channel that is removed and set up again also has a new `id`, and the old one keeps returning 404.

The new `id` is found by looking the channel up by its Slack identifiers:

```hcl
data "anthropic_beta_claude_tag_slack_channels" "one" {
  slack_workspace_id = "T0123ABCD"
  slack_channel_id   = "C0456EFGH"
}
```

The `id` of the returned entry in `items` is the current one.